A prompt like "Show me our top 20 customers by…", finished with whatever measure matters, tells Claude exactly which data to pull from a Databricks workspace. A loose instruction such as "Analyze customers" names a subject without identifying the data being sought. Rewriting the loose version into the precise one follows a recommended habit for users of Claude's Databricks integration: be specific about the data being looked for.